`client.beta.environments.create` is the Python SDK call for defining the sandbox in which a Claude Managed Agents (beta) agent runs. Setting `"type": "cloud"` in `config` produces a cloud environment, and the returned object provides `environment.id`.

```python
environment = client.beta.environments.create(
    name="quickstart-env",
    config={
        "type": "cloud",
        "networking": {"type": "limited", "allow_package_managers": True},
    },
)

print(f"Environment ID: {environment.id}")
```

A self-hosted sandbox is the other option; it runs tools on your own infrastructure instead.